**Q: I'm writing a prompt so Claude can summarize pieces of my docs for search. Is pasting in the chunk text enough, or should I add more?**

Add more. The chunk-summarization prompt in the Claude Cookbook retrieval augmented generation guide (July 2, 2024), sent to `claude-haiku-5-5`, includes a short description of the whole knowledge base, then the chunk's heading and text. It asks for a 2-3 sentence summary of the key points and explains what the summary is for. An excerpt of the Python f-string:

```text
Context about the knowledge base:
{knowledge_base_context}
Content to summarize:
Heading: {doc["chunk_heading"]}
{doc["text"]}
Please provide a brief summary of the above content in 2-3 sentences. The summary should capture the key points and be concise. We will be using it as a key part of our search pipeline when answering user queries about this content.
```

In that guide, `knowledge_base_context` describes Anthropic's documentation; replace it with a description of yours.